Owen's developers use Claude Code sessions that call an internal package server running in the same cluster as their proxy. Nothing in his setup scrapes health metrics yet. He needs the firewall rules to match both facts.

In the NetworkPolicy for the Claude Code self-hosted Agent Proxy's pod, each same-cluster host that sessions call needs its own `egress` item for its pods and port, so Owen adds one for the package server. If his network plugin matches cluster IPs, he also allows the cluster IP of DNS and of that host.

The example policy has an `ingress` item for the proxy's health port:

```yaml
- from:
    - namespaceSelector:
        matchLabels:
          kubernetes.io/metadata.name: <monitoring-namespace>
  ports:
    - port: 8081
```

Since no monitoring or load balancer reads port `8081` in his cluster, Owen deletes this whole item, its `ports` included.